Adding, changing or removing a DNS record at the Muumuu Domain registration service corresponds to the tools `create-me-dns-record`, `update-me-dns-record` and `delete-me-dns-record`. Existing records can be listed with `list-me-dns-records` or `list-me-dns-records-by-fqdn`. All five DNS tools are part of MuuMuu Domain, the plugin that GMO Pepabo lists in the Claude marketplace.